`docker compose down` and `docker compose up --build -d` switch a self-hosted Claude Managed Agents deployment on Docker Compose from the old release to the new one. Start in the old Compose directory, where the first line confirms that the new `.env` exists before stopping the old stack:

```bash
ls "<new-directory>/.env" && docker compose down
cd "<new-directory>" && docker compose up --build -d
```

The second line builds and starts the new stack, waiting until your server is healthy. Replace `<new-directory>` with the full path of the `compose` directory in the new archive. Never add `-v` to `down`, since it deletes the database.